Kwame's agent submits drawings to a print shop's order form. The ready-made upload check confines files to his chosen folders, but he wants an extra rule of his own on top, and he has started writing folder-containment logic from scratch.

He can skip that part. In the Anthropic Python SDK's browser toolset (`browser_toolset_20260801`), the `file_policy` option accepts any `BetaFilePolicy`, and the shipped `BetaLocalFilePolicy` is only one of them. To write a custom policy, Kwame implements `BetaFilePolicy` and builds on `beta_check_upload_path(path, roots)`, adding his own rule around it. He passes the result as `file_policy` when he constructs his driver, the class that controls the browser.

The SDK runs the file policy on each `file_upload`, before `confirm` (the approval callback) and before the call reaches the driver. An exception from the policy refuses the call.